**I run campaigns and often have to present the plan to my team. A colleague said the Automations.app slides plugin for Claude has a skill just for marketing presentations. True?**

Your colleague is correct. The plugin, listed in the Claude marketplace as Presentations & Slides Design - Automations.app, includes a skill named marketing-strategy-deck. Its listing says the skill creates actionable presentations for marketing strategy and for campaigns. Four things ground those presentations, according to the description: the audience, the objectives, the channel choices and measurement. A campaign plan that has to explain who it targets, what it aims for, which channels it uses and how results will be measured lines up with what marketing-strategy-deck is described as producing.